Dmitri's monitoring dashboard for a long-running coding agent takes the final usage record and plots it as the context size. One day it shows a few thousand tokens for a conversation he knows was huge.

The final record was a `compaction` entry. In the Claude beta Messages API's `usage.iterations`, such an entry reports the token usage of the compaction operation itself, which is the server-side request that summarizes the context being closed. It does not report the size of the context that was compacted away, and its counts can be much smaller. For example, a compaction that closes a ~200k-token context can report only a few thousand tokens.

The context window size should not be derived from a `compaction` entry, even when it is the last entry. Dmitri changes the dashboard to calculate it from the last `message` entry, the kind that represents a model sampling iteration.